An online coding school wants an agent to work through each student's project over many steps, remembering what it has already done, while the tutor watches events arrive in a dashboard. The team's prototype runs on a spare machine under a desk, and they would like to stop looking after it.

The Sessions API, a beta part of the Claude API, runs stateful agent sessions in managed cloud sandboxes. Stateful means that a session keeps its state as the work goes on, and managed means the team doesn't host the sandbox. Two endpoints are involved:

```
POST /v1/sessions
GET /v1/sessions/{id}/events/stream
```

The school's backend posts to the first endpoint to run a session. It then puts that session's ID in place of `{id}` and reads the event stream to feed the dashboard. Access to beta features works through beta headers.